During tax season, a bookkeeper on Claude Pro turned on paid extra usage so that she wouldn't be blocked mid-task. The rush is over, and she wants to go back to her plain subscription with no additional consumption. Her workaround so far has been to stop chatting whenever a limit notification appears.

What she turned on is usage credits, the pay-as-you-go feature of the Pro, Max, and Ultra plans, and it can be disabled at any time. She does this in Settings > Usage, the same page where usage credits are enabled. Once they are disabled, she has access only to her plan's included usage, so reaching the five-hour session limit or the weekly limit no longer switches her requests to pay-as-you-go pricing.